# Who holds the dial? Customer-controlled and fixed retention rules for Claude

Anthropic's retention rules for the Claude API and the Compliance API can be sorted by who determines the result.

**The customer grants or withholds training use.** Data that a Claude API feature retains stays out of model training unless the customer expressly permits otherwise. Silence is not permission.

**The organization sets the period for claude.ai content.** Chats, files and projects from claude.ai that are accessible through the Compliance API last as long as the organization's retention policy says. The control is in claude.ai: open **Organization settings**, then **Data and privacy**. An individual user can shorten the result by deleting content sooner.

**That setting can also replace a default.** Local session transcripts, which come from apps such as Cowork and Claude Code running on users' machines, are stored for 6 years by default. A finite custom conversation retention period takes the place of the 6 years. Organizations with HIPAA readiness and sessions under zero data retention (ZDR) follow separate capture rules.

**One duration is simply stated.** The Compliance API's Activity Feed retains data for 6 years.

**One category starts with no number.** Remote session transcripts, produced by Cowork in the cloud and Claude Tag, come without a default retention period.

**One rule turns on qualification.** Anthropic does not retain Claude API prompts and outputs by default, but the models it designates Covered Models require 30-day retention. An organization avoids that only by qualifying to use those models with ZDR.

Compliance API data follows its own retention model, outside the Legacy ZDR and HIPAA arrangements, so its durations should be read separately from the Covered Models rule.